**Arguments to `/telegram:configure`**

`/telegram:configure`, the setup skill of the Telegram plugin in Anthropic's claude-plugins-official repository, chooses its action from the argument it receives. With no arguments it shows status and guidance. Given a bot token it saves that token. Given `clear` it deletes the `TELEGRAM_BOT_TOKEN=` line from `.env`, or deletes the file if that is the only line.

```
/telegram:configure
/telegram:configure <token>
/telegram:configure clear
```